**Traffic at the MCP server, silence at the authorization server**

When Claude's first request arrives at a remote MCP server but nothing ever reaches the authorization server, OAuth discovery is the likely point of failure. Claude needs the protected resource metadata to locate the authorization server, and it has two ways to get it. One is a pointer on the `401` response:

```http
WWW-Authenticate: Bearer resource_metadata="https://mcp.example.com/.well-known/oauth-protected-resource"
```

The other is probing well-known paths on the MCP server's origin. If the header is absent and those paths answer `404`, the connection ends with "Couldn't reach the MCP server."